The `cold-start-interview` skill belongs to the privacy-legal plugin in Anthropic's claude-for-legal GitHub repository, and it scripts the first words Claude says in the setup interview. Claude names the work it will help with: DPAs (data processing agreements), DSARs (data subject access requests), PIAs (privacy impact assessments), and "keeping an eye on when the regs move under you." It then says that before doing any of that it needs to know "what kind of privacy shop this is," and it puts the time at ten minutes.